A lab technician uses an AI chat to choose which of ten sample racks to spot-check, typing "Pick a random number between 1 and 10" each time, and notices that rack 7 keeps getting inspected. The Claude Academy course AI Fluency for Scientists (beta) explains why. An AI returns an answer based on statistical probabilities. People have favorite numbers and 7 is the most common: Kubovy and Psotka (1976) asked 558 people for the first digit that came to mind, and about 28% said 7. The AI learned from what people wrote, so it gives the most likely answer and often picks 7. A true random number generator would choose each number about 10% of the time.